The `org:admin` scope is the access-token scope required by Admin API requests that set up customer-owned storage on Google Cloud Storage for Enterprise Frontier Safeguards (EFS), a Claude Platform feature in beta. Customer-owned storage keeps a workspace's Sealed Safety Data in a bucket in your own cloud account. Each setup request must carry a token with this scope, and there is a second condition: the account behind the token must have the admin role. Both rules hold for cURL, the `ant` CLI and every Anthropic SDK.